**Q: My understanding was that Claude Tag throws everything away once a task ends because the sandbox is temporary. So the only record is in Slack?**

The sandbox is temporary, but Slack isn't the only record. Anthropic keeps a transcript of each Claude Tag session. The sandbox is just the cloud computer where Claude runs commands and holds working files, and it is released a few minutes after the session finishes its turn.

The transcript holds everything Claude read and said in the thread. It lets the session pick up where it left off when someone replies, for as long as the session is kept. Deleting messages or the thread in Slack doesn't remove them from the transcript. On the Enterprise plan with the Compliance API enabled, your organization can read session transcripts through that API.